**A colleague forwarded me "Set up CMEK with AWS KMS" because we run on AWS. Safe to start following it?**

Check the Claude Console sidebar first. Customer-managed encryption keys (CMEK) have two AWS setup paths, and running on AWS doesn't settle which one applies. When the sidebar reads **Account managed by AWS**, the guide your colleague sent is the wrong one, and you need the procedure for Claude Platform on AWS. That procedure has you create an AWS KMS key inside your own AWS account and then attach the key to a workspace. When the sidebar doesn't carry that label, "Set up CMEK with AWS KMS" is the one to follow.